**Q: Nuvemshop Sales & CRO Skills - Automations.app plugin: what topics do the skills cover? Anything on payments or shipping?**

Yes, payments and shipping both appear. According to its listing in the Claude marketplace, the plugin has 10 skills for Nuvemshop, and the listing names these subjects:

- product variants
- mobile checkout
- Pix
- installments
- Brazilian shipping by CEP
- coupon profitability
- popup opt-ins
- cart recovery
- Shopping feeds
- GA4

For payments, look at Pix and installments, along with mobile checkout. Shipping is addressed as Brazilian shipping by CEP. The remaining subjects are product variants, the profitability of coupons, opt-ins through popups, recovering carts, Shopping feeds and GA4. All ten skills in Nuvemshop Sales & CRO Skills - Automations.app are described as English skills.